Nadia runs IT for a freight company whose Claude Desktop users sign in to Microsoft Foundry with their work accounts. Her developers want the same in the terminal, without setting up Azure credentials by hand.

Claude Code supports this through in-app Entra ID sign-in, configured in the Enterprise Admin Console. On the **Connection** page, it appears as **Foundry** with **Interactive sign-in**, and Claude Code uses the same fields as Claude Desktop. Claude Code signs developers in this way from version 2.1.345, unless **Entra ID sign-in flow** is `broker` and browser sign-in hasn't been allowed.

Developers on earlier versions still need their own Azure credentials. A Microsoft Foundry key also works for them, but only if **Azure AI Foundry base URL** is empty. Nadia should finish setting up the sign-in before her developers update to 2.1.345.